Before an edit to a product counsel profile is saved in Anthropic's Product Counsel plugin, the user is meant to see the existing value, supply a replacement, hear how the change plays out downstream and confirm it. Writing to the config is the last action. Changes are also handled singly, without repeating all the questions of the cold-start setup interview. These instructions to Claude are part of the `/product-legal:customize` skill in the anthropics/claude-for-legal repository.